`tools`, `mcp_servers` and `skills` are the array fields of a Claude Managed Agents agent. When an update (`POST /v1/agents/{id}`) includes one of them, the array sent replaces the stored array wholesale, with no merging of old and new entries. Sending `null` or an empty array `[]` clears the field.

For example, this update body removes all of the agent's skills:

```json
{"skills": []}
```